DRACO, a set of research tasks, is where Anthropic measured the effect of time signals on a single Claude Opus 5.5 agent running at `medium` effort. The agent was told that time matters and was shown the elapsed time on every request. On the typical task, meaning the median one, time fell by 47% and cost fell by 60%. The average score came out 4.1 points lower. The time and cost figures are medians and the score figure is an average, and all three describe one model on one benchmark.